**Incident review (illustrative): the upgrade that succeeded and then failed**

*System:* a support agent on Claude Managed Agents (beta), driven by a Python client.

**What happened.** An engineer pointed the production agent's definition at a newer Claude model. The update call returned without an error, so the change was marked complete. New sessions then emitted a `session.error` event whenever they called the model.

**Cause.** The new model had a data retention requirement that the workspace didn't meet. In Managed Agents the update can succeed in that state, and the problem surfaces only when a session calls the model. An accepted update is not evidence that the model is usable.

**Second finding.** The review also showed that the client read only `stop_reason` on `session.status_idle`, the event that a session emits when the agent has nothing more to do. A turn counts as refused when either `stop_details` or `stop_reason` has the type `refusal`, so the check was widened:

```python
case "session.status_idle":
    refused = any(
        field and field.type == "refusal"
        for field in (event.stop_details, event.stop_reason)
    )
```

The fields are `stopDetails` and `stopReason` in Java and PHP, and `StopDetails` and `StopReason` in C# and Go. A refusal that carries no details can still look like an ordinary end of turn.

**Actions.**

1. Before any model change, confirm three things about the workspace: it can use the model, its rate limits for that model are high enough, and it meets any data retention requirement.
2. Stop trying models on the live agent. Build a copy with the new model, the draft prompts, the chosen settings and the advisor (a second model that the agent consults).
3. Run typical tasks on the original and on the copy, then compare results, cost and latency before updating the original.